Marisol runs a small accounting practice and wrote a plugin that formats client summaries. It is listed in Anthropic's directory, the catalog that people browse on claude.ai and in Cowork. A colleague added it on claude.ai, then asked whether he had to set it up a second time for his terminal sessions.

A directory listing also reaches Claude Code. When a person installs a plugin from the directory on claude.ai, the plugin is on their account, and Claude Code loads it through account sync under the identifier `<name>@synced`. If Marisol's plugin is named `client-summary`, her colleague's Claude Code sessions load it as `client-summary@synced`. Plugins in Claude Code are identified as `name@marketplace`, and for a plugin installed from the directory on claude.ai, the part after the `@` is `synced`.